A customer who didn't match last time might match later, so recheck them each time Anthropic publishes a new version of the file used for zero data retention (ZDR) eligibility. Code that reads the file should expect a header row, a `legal_name` column, and a `domains` column that may hold several semicolon-separated values or none. Every release is a whole CSV, complete on its own, and carries a distinct `elst_` ID. Together these versions make up the eligibility list.